Hundreds of timetable CSV files sit on a heritage railway's office machine. The volunteer who maintains them wants a Claude agent to find clashes, correct rows and run a validation script locally, and he would rather not write a worker program.

The `ant` CLI includes a ready-made worker for self-hosted Claude Managed Agents environments, where tools execute on your hardware. It offers exactly six built-in tools: `bash`, `read`, `write`, `edit`, `glob` and `grep`. Those cover searching, editing and running scripts.

After creating the environment, generate its environment key (`sk-ant-oat01-...`) on the environment's page in the Console. Export the key and start polling:

```sh
export ANTHROPIC_ENVIRONMENT_KEY=sk-ant-oat01-...
ant beta:worker poll --environment-id env_... --workdir /workspace
```

The list of six is fixed, so a custom tool would require the SDK worker. The CLI worker also does not mount memory stores.